**Questions and answers: Resumable Messages, tokens and zero data retention**

*What is a resumption token?*
It is the value that the Claude API can return when it pauses a long response under Resumable Messages, a beta feature enabled with the header `anthropic-beta: resumption-2026-10-08`. Your application sends the token back with the complete blocks, and the same assistant turn carries on.

*Can Resumable Messages be used under zero data retention (ZDR)?*
Yes, they are ZDR eligible. Keep in mind that each model may bring data retention requirements of its own, and those continue to apply when resumption is enabled.

*Does pausing a turn lengthen retention?*
Under ZDR, no retention is added by a pause. The reason is where the token lives: you hold it between requests.

*Can I decode the token to see what Claude wrote?*
No. Its contents are opaque, and the holder has no way to read the output inside. To show output from a block that was cut off at a stop other than `refusal`, read `incomplete_content` or that block's stream events.

*If I add Resumable Messages to a Message Batches job, does the batch become ZDR eligible?*
It doesn't. Message Batches fall outside ZDR eligibility whether or not resumption is involved.

*What about message threads?*
The answer is the same. Threads are ineligible for ZDR on their own, and they stay ineligible when combined with Resumable Messages.